**Permissions for turning on Claude's pull request reviews**

Two permissions have to come together before Claude's agents can be set up to review an organization's GitHub pull requests. On the Claude side, the person must be an Owner or Primary Owner of a Team or Enterprise plan. On the GitHub side, that person must be allowed to install GitHub Apps in the GitHub organization. With both in place, and zero data retention not enabled, one organization-wide activation and a choice of repositories set up Code Review for Claude Code.